**Template, examples, conditional workflow: three common patterns**

The template pattern, the examples pattern and the conditional workflow pattern are three common ways to write content for an Agent Skill on Claude Platform. With the template pattern, the Skill supplies the format that output should take, at a level of strictness matched to the need. The examples pattern gives Claude input/output pairs to learn from. The conditional workflow pattern walks Claude through decision points, such as whether a document is being created or edited.